**`messages.create` with a prefill on Claude Opus 4.5 (Python)**

`messages.create` sends a prefill when the last item in `messages` is an `assistant` message that you wrote. Here Claude Opus 4.5, which is deprecated on Anthropic-operated platforms, continues `The answer is (`.

```python
import anthropic

message = anthropic.Anthropic().messages.create(
    model="claude-opus-4-5-20251101",
    max_tokens=1,
    messages=[
        {
            "role": "user",
            "content": "What is Latin for ant? (A) Apoidea, (B) Rhopalocera, (C) Formicidae",
        },
        {"role": "assistant", "content": "The answer is ("},
    ],
)
print(message)
```

The response has `text` equal to `C`, `output_tokens` of 1, and `stop_reason` `max_tokens`, because the limit ends it after one token. Raise `max_tokens` when the expected answer is longer than a letter.